**Q: We never defined `allowedEgressHosts`. Does that mean Claude's drawings are cut off from the network everywhere?**

Not in every case. In Claude Desktop on third-party (3P) 20.3155.0 or later, having no `allowedEgressHosts` list means drawings in tasks and chats reach no site. The exception is a Code session on a device whose only configuration is the local configuration file. There a drawing can reach all six public library and font sites: `cdnjs.cloudflare.com`, `cdn.jsdelivr.net`, `unpkg.com`, `esm.sh`, `fonts.googleapis.com`, and `fonts.gstatic.com`.

To keep drawings while cutting off those sites, set `disableNonessentialServices` to `true`. Drawings continue to work under that setting, but they reach no site.